# Worked example: rolling out ten marketing skills on Claude Enterprise

Priya owns a Claude Enterprise organization, and the marketing team has handed her ten skills that they want to use. Her first thought is to provision all ten through **Organization settings > Plugins & skills**. That route immediately gives each skill to every user, including engineers and accountants who have no use for campaign workflows.

**Testing comes first.** Priya uploads the skills to her own account, where they appear among her personal skills in **Customize > Skills**, and runs each one. Owners are advised to confirm on their own account that a skill works as expected before distributing it more widely.

**A description needs fixing.** One skill drafts product launch emails, but its description reads "Helps with writing." Claude relies partly on a skill's description to determine when to use that skill automatically, so the text has to reflect the skill's real function. Priya rewrites it as "Drafts product launch emails in the marketing team's format."

**The audience gets narrowed.** All ten skills matter to a single team, so Priya bundles them into a plugin and assigns the plugin to the marketing group. This way of targeting a group is an Enterprise plan feature.

**The result.** Marketing group members see the ten skills, and everyone else doesn't. The skills appear in chat (on the web and in the "Chat" tab of Claude Desktop), in Claude Cowork, and in Claude Code in the terminal for users who sign in with their Claude account.